# Decision Guide: What Should a Builder Delegate to AI?

One stated goal of the first lesson in Claude Academy's "AI Fluency for builders" course is that learners can decide if, when and where to delegate to AI in the builder process. A builder here is a product person, designer or maker who owns everything from the customer problem through to the shipped solution.

## The rule of thumb

| Kind of work | Handing it to AI is |
|---|---|
| Implementation | Usually safe |
| Judgment | Usually not safe |

Both rows say "usually". The course offers a default and not a guarantee, so an individual task can be an exception in either direction.

## A sentence that sorts your work

Before opening any AI tool, the course has you complete this sentence in writing:

> "If AI could handle ___, I could spend more time on ___, which is where the most important decisions get made."

The first blank names work you would like to hand off. The second names the work where your most important decisions happen. The lesson's reflection then asks what the finished sentence reveals about where your energy is going compared with where it should be.

## Putting the two together

- **If the first blank describes implementation,** such as building out a screen whose design is settled, it fits the category that is usually safe to delegate.
- **If the first blank describes judgment,** such as choosing which customer problem to solve, it falls in the category that is usually not safe to delegate.

The same lesson has you build a reusable brief that gives AI your values, constraints and context, and that brief is where you record where you want AI involved and where you don't.